**Setup isn't open for this organization yet** is a status on the Enterprise Frontier Safeguards (beta) application page in Anthropic's Verification Portal. It means approval was granted but the current organization can't accept the terms, and the next step is **Contact support**. **Not eligible yet** is a separate status: either Anthropic didn't approve the application or the approval has ended. If the page states when you can reapply, wait until then and click **Apply again**; if it doesn't, use **Contact support**.